To guide a cook through any recipe in real time, whatever its origin, Claude works with input from several pieces of hardware. An RGB camera and a thermal camera sit on a custom hardware platform alongside a microphone and speaker. This combination makes up the AI kitchen device built by Gambit Robotics, as Anthropic's customer case study describes it.